**I've integrated other SDKs before, and my understanding is that a `ZoomCCItem` for Zoom Contact Center needs both an entry ID and an API key. Is that right?**

No, it takes one or the other. The Contact Center Android SDK lifecycle guide in the partner-built Zoom plugin, found in Anthropic's knowledge-work-plugins repository, lists the credential as `entryId` or `apiKey`. A `ZoomCCItem` is the item you build during channel initialization and hand to `service.init(item)`. Alongside that `entryId` or `apiKey`, the guide has you supply `sdkType` and `serverType`. Campaign fields are added only when they are needed. As one example of the choice, the guide initializes a scheduled callback channel with `apiKey`.